Keeping login credentials away from the AI tool is the purpose that Copilot Money gives for its sign-in method: it says Copilot credentials are never shared when a user connects the personal finance app to Claude. How the data itself may be used is something the company advises checking in the AI tool's privacy policy before connecting. The login standard behind the Copilot Money connector is OAuth, which Copilot Money calls the same secure standard that its data aggregators use.